**I'm upgrading from Claude Opus 4.5 on Google Cloud, the Google managed offering. My code points at a regional endpoint. Does that keep working for Claude Opus 5.6?**

It won't. On Claude Models on Google Cloud (Google managed), Claude Opus 5.6 is not served from regional endpoints. Point your code at a global endpoint or a multi-region endpoint, and send `claude-opus-5-6` as the model ID.

This endpoint change is a migration step for code coming from Claude Opus 4.6, Claude Opus 4.5 or Claude Opus 4.1. It concerns the Google managed offering specifically. Google Cloud also has an Anthropic managed offering, which uses the same `claude-opus-5-6` ID, so confirm which of the two you are on.